Marcus is building a code-review bot that should remember a repository's conventions between pull requests. He makes raw HTTP calls to the Claude API without an SDK, and he needs to know what to send so that the long-term notes feature accepts his requests.

He wants memory stores, a beta feature of Claude Managed Agents that keeps information after a session ends. Requests to memory store endpoints, such as `POST /v1/memory_stores/{memory_store_id}/memories`, require the beta header `agent-memory-2026-07-22`. That requirement holds on the Claude API, Claude Platform on AWS, and Claude Models on Google Cloud (Anthropic managed).

Session endpoints are different: they use `managed-agents-2026-04-01`, including when Marcus attaches a store to a session. He should send only `agent-memory-2026-07-22` on the memory store calls, because adding `managed-agents-2026-04-01` alongside it returns a 400 error on those three platforms.